**Q: Can I loop over every machine in our Docker Compose fleet and run the setup container on each one? It's a Claude Enterprise MCP tunnel, and scripting it identically everywhere would be simplest.**

Leave the added hosts out of that loop. On a Docker Compose MCP tunnel in Claude Enterprise, setup runs on the install's first host and nowhere else. On an added host, meaning a host that joined after the first, a setup run can do two kinds of damage: it can add a second certificate authority (CA) to the tunnel, and it can replace the certificate on that host.

When you restore or rebuild `data/` on an added host, it gets its certificate by copying it from the first host, unless you use your own server certificate. Run setup on the first host only when a documented step or fix calls for it.